A smart-home voice helper has Claude Sonnet 5.5 respond without reasoning first, so lights switch on promptly. The spoken confirmations still run long, and an engineer assumes the only token dial disappeared along with the reasoning.

The effort parameter works with or without thinking, because it applies to every output token: text, tool calls and function arguments, plus thinking when active. Lower effort also means fewer and terser tool calls. In Python:

```python
import anthropic

client = anthropic.Anthropic()
response = client.messages.create(
    model="claude-sonnet-5-5",
    max_tokens=4096,
    messages=[{"role": "user", "content": "Suggest a cozy evening lighting scene."}],
    thinking={"type": "between_tools"},
    output_config={"effort": "low"},
)
```

On Claude Sonnet 5.5, `between_tools` is the value for responding without up-front thinking; don't send `"disabled"`. It works at `low`, `medium` and `high` effort and returns a 400 error at `xhigh` or `max`.